Omar's team wants Claude Code sessions to read from an AWS service without anyone minting long-lived access keys. Their proxy already runs on an AWS machine whose identity is an old, broadly privileged one.

On AWS or Google Cloud, the self-hosted Agent Proxy can use its own cloud identity: it signs requests or gets tokens as the identity of the machine or pod it runs on. That fits Omar's goal, because the credential comes from where the proxy runs.

The broad privileges are the problem to fix first. When the proxy signs a request with its AWS identity, or adds a token from its Google Cloud identity, the request gets that identity's permissions. Omar should give the identity only the access that the sessions need, so he cuts it down to the reads they perform before relying on it.